Dana leads security investigations at a logistics firm on Claude Enterprise. Her team's rules for AI use sit in a shared document, written as ordinary sentences, and an analyst spot-checks activity against them by hand.

Lumia Security's integration with the Claude Compliance API fits this. The Compliance API is the interface that security platforms use to monitor Claude activity. Lumia analyzes Claude Enterprise conversations, files, and session transcripts against organization-specific policies written in natural language. It detects sensitive-data exposure, risky behavior, and policy violations, which supports investigations and compliance oversight.

The integration is available in beta, with general availability planned for December 2026. To prepare, Dana asks the organization's Primary Owner to enable the Compliance API from Organization settings > API, since no other role can do so. An access key is then created on the same page with "+Create key" under Keys.